Rafael leads a small web team and is happy for Claude Code to launch subagents, but he doesn't want those subagents running on Opus. Blocking the Agent tool outright would go too far. He needs a rule that looks at how the tool is being called.

Claude Code 2.1.178 added a syntax for permission rules that matches a tool's input parameters. Its general form is:

```
Tool(param:value)
```

The tool name comes first, and the parentheses hold a parameter and the value to match. The `*` wildcard is supported in this matching. Anthropic's changelog gives an example for blocking Opus subagents, which is exactly Rafael's case:

```
Agent(model:opus)
```

Here the tool is `Agent`, the parameter is `model` and the value is `opus`, so the rule targets Agent calls with that model input.